Minutes after the Owner at her publishing house cut a Slack workspace off from Claude, Inés noticed something odd. Mentioning Claude in the editorial channel got no answer, yet her private chat with it still replied. She wondered whether the change had failed.

It hadn't. This is how Claude Tag, the product that runs Claude in Slack, behaves after an Owner disconnects a workspace. Claude stops responding in channels immediately. One-to-one direct messages keep working on each member's own Claude account until the deletion removes that member's account link, the connection between their Slack account and their Claude account.

On Enterprise Grid, account links stay while another workspace in that Grid, or the Grid itself, is still connected to the organization. Inés should also know that the disconnect deletes members' direct-message conversations with Claude in that workspace from Anthropic's side.